# How to deploy the Claude Code Agent infrastructure from riv2025-long-horizon-coding-agent-demo

These steps follow the infrastructure README of anthropics/riv2025-long-horizon-coding-agent-demo, an archived, unmaintained demo repository whose AWS CDK stack runs an agent container on ECS Fargate.

**1. Prepare.** Install dependencies, configure AWS credentials and bootstrap CDK. The bootstrap is needed the first time only.

```bash
npm install
aws configure
cdk bootstrap
```

**2. Preview and deploy.** Custom settings are optional and go through `-c`.

```bash
cdk diff
cdk deploy
cdk deploy -c projectName=my-agent -c environment=prod
```

**3. Save the outputs.** CDK prints six values after deployment: EcrRepositoryUri, EcsClusterName, EcsServiceName, EfsFileSystemId, LogGroupName and AnthropicApiKeySecretArn. The README says to save them, because they are needed for deployment.

**4. Set the Anthropic API key.** The stack creates the Secrets Manager secret, but its value has to be set by hand.

```bash
aws secretsmanager put-secret-value \
  --secret-id <AnthropicApiKeySecretArn> \
  --secret-string "your-api-key-here"
```

**5. Build and push the image.** Run the build from the project root, tag the image with the ECR address, log in to ECR and push.

```bash
docker build -t claude-code-agent:latest .
ECR_URI=<EcrRepositoryUri>
docker tag claude-code-agent:latest $ECR_URI:latest
aws ecr get-login-password --region us-east-1 | \
  docker login --username AWS --password-stdin $ECR_URI
docker push $ECR_URI:latest
```

**6. Roll out the image.** Force a new deployment so that the ECS service uses the image that was just pushed.

```bash
aws ecs update-service \
  --cluster <EcsClusterName> \
  --service <EcsServiceName> \
  --force-new-deployment
```

Each placeholder in angle brackets is replaced with the matching value saved in step 3.